One path in the Claude API, `/v1/organizations/api_keys/{api_key_id}`, serves two operations on a single organization API key, and the HTTP method decides which one runs. A GET request reads information about the key, which is the Retrieve API Key endpoint. Changing the key is done by sending POST to the identical path, and that endpoint is named Update API Key.